**Worked example: fixing a failing test with Claude Code**

Priya has joined a project and a login test is failing. She starts Claude Code in the terminal and wants to approve the work herself, so she presses Shift+Tab until the status bar shows "manual mode on." In manual mode, Claude asks before changing a file or running most commands. Had she been in Claude Desktop, she would have chosen "Manual" in the mode selector.

She doesn't know the file or function name, so she has little to give `grep`. She asks instead:

```
Where is user authentication handled? Show me the file and the key function.
```

Claude Code explores the repository without being given any paths and reports the location. Asking like this is often quicker than `grep` when the exact symbol or filename is unknown.

Next comes the primary Claude Code workflow, in which the user describes a symptom and Claude investigates and proposes a fix:

```
This test is failing: <paste the error>. Find the cause and fix it.
```

The proposal arrives as a diff with three choices. Priya disagrees with the first attempt, picks "No," and explains her reason. She accepts the revision with "Yes," which applies only that change. She skips "Yes, and don't ask again for edits," because it would auto-approve file edits for the rest of the session.

Finally she hands over the git work:

```
Stage my changes and write a commit message that follows our existing style.
```

With her approval, Claude Code runs `git` and matches the repository's existing commit conventions.